**If I hook Claude up to Google Drive, whose files can it see? And who runs that connection, Anthropic?**

Google builds and runs the Google Drive connector for Claude. Access follows the Google account you sign in with: every person who uses the connector signs in with their own account, and Claude can reach only the files that this account is able to open.

In practice, a document that your Google account can't open is out of Claude's reach in your conversations too. A coworker who connects Google Drive signs in separately, so what Claude can reach for them is set by their account, not by yours.